# Questions on hook output: TeammateIdle compared with ConfigChange in Claude Code

`TeammateIdle` runs when an agent team teammate is about to go idle. `ConfigChange` runs when a configuration file changes during a Claude Code session. The same hook output means different things for the two events.

**What does exit code 2 do?** For `TeammateIdle`, it keeps the teammate working. This script uses it to require a build artifact:

```bash
#!/bin/bash

if [ ! -f "./dist/output.js" ]; then
  echo "Build artifact missing. Run the build before stopping." >&2
  exit 2
fi

exit 0
```

For `ConfigChange`, exit code 2 blocks the settings or skill reload that follows the change, as does top-level JSON `"decision": "block"`. Leaving `decision` out allows the reload. Blocking is ignored for `policy_settings` changes.

**Who reads the message?** The teammate receives the stderr text from the script above as feedback. A blocked configuration change shows nothing to the user or to Claude, whether the hook supplies `reason` or stderr. Claude Code writes a line to the debug log and does no more.

**What does `continue` do?** A `TeammateIdle` hook that returns `{"continue": false, "stopReason": "..."}` sends the teammate idle, even when another `TeammateIdle` hook, such as the artifact check, blocks. The `stopReason` shows up in the teammate's transcript. In `ConfigChange` output, Claude Code discards `continue`, along with `systemMessage`.

**Does blocking a reload discard the settings change?** No. To discard a settings change, undo it on disk and restart each running session.